**Just got made organization admin, and a developer asked me for "a service account." Where in the Claude Console do I do that, and is creating it enough?**

Go to the Service accounts page at `platform.claude.com/keys/service-accounts` and create it there. Creating service accounts is a job for an organization admin, which explains why the request came to you.

Creation is the first of two steps. You also add the new service account to the workspace where the developer's integration runs. A service account key acts as the service account, and it works in one workspace or in the workspaces where the account's role allows API use.

If the developer is replacing a legacy workspace key, expect a follow-up request, since an organization admin creates the service account key too.